**Decision guide: Is the Claude Ultra plan the right fit?**

*Are you subscribing for yourself or for a group?* Ultra is a paid plan for individual consumers. If you belong to an organization that wants to use Claude with a team, the Team and Enterprise plans are the ones to review.

*Do you need much more capacity than Pro offers?* Each week, Ultra includes 10 times the usage of the Claude Pro plan. It is not unlimited: one weekly limit applies across all models, and Fable has its own separate weekly limit. Someone who relies heavily on Fable should keep both limits in mind.

*Do you write code in a terminal?* Ultra includes Claude Code for terminal-based coding workflows, covered by one unified subscription.

*Do you also call Claude through the API?* The plan comes with monthly credits for the Claude API.

*Does early access matter to you?* Ultra subscribers get priority access, meaning they are among the first to experience new models, features, and products.

*Do you want annual billing?* Ultra does not offer it at present. The plan is currently available only as a monthly subscription.

An individual developer who keeps running out of weekly usage on Pro, works in Claude Code, and is comfortable paying month to month matches the plan well. A manager buying access for a department does not, and should compare Team and Enterprise instead.